Three candidates are shown to the user when a lead cannot be matched. They are the top 3 from a search with looser filters, made through `mcp__claude_ai_Apollo_MCP__apollo_mixed_people_api_search`. The user, rather than Claude, picks the right one, and Claude then re-enriches. This path applies only if the match through `mcp__claude_ai_Apollo_MCP__apollo_people_match` fails, and it is part of Step 2 of the Apollo plugin's enrich-lead skill.